**When Claude edits a script that a Claude Code hook runs**

Suppose a `PreToolUse` or `PermissionRequest` hook in Claude Code runs a script, and during a task Claude modifies that same file. From version 2.1.346 onward, that edit gets checked. The release note of December 11, 2026 named those two hook types, and the Claude Code feature that it changed to perform the check was auto mode.